**Three views of one connection: Protocol, Network, and Console**

The MCP Inspector web client presents a connection's traffic in three tabs, each at a different level of detail.

The **Protocol** tab is the JSON-RPC transcript. Every request sits paired with its response, notifications appear inline, MRTR rounds are grouped so that they read as one conversation, and spec errors are rendered by class.

The **Network** tab goes down to HTTP and applies to servers that use SSE or Streamable HTTP. It records status codes, request and response headers, and bodies. On modern connections it highlights the standardized `Mcp-*` headers and decodes sentinel values. Requests are categorized: Server Card and AI Catalog requests go under `discovery`, which stands beside `auth` and `transport`.

The **Console** tab serves the other kind of server, one that runs as a process over stdio. It displays that process's `stderr`, the place where most stdio servers write their own diagnostics.

The tabs treat secrets differently. In Network, credential values in headers and bodies display as `••••••••` until you use the **Reveal** toggle, which exists per body and per headers table. This masking is visual, and the log still holds the values as sent. **Export** writes redacted copies. Three kinds of content are removed at the moment an entry is captured and can never be revealed: credential query parameters in a URL, webhook signing secrets, and truncated JSON bodies. Protocol and Console otherwise show traffic as it was sent. Entries can be cleared or exported.